**`coworkTabEnabled`, `chatTabEnabled` and `chatAdvancedFileAnalysisEnabled`: deprecated in Claude Desktop**

`coworkTabEnabled`, `chatTabEnabled` and `chatAdvancedFileAnalysisEnabled` were deprecated in Claude Desktop v4.16336.0 (2026-11-03), with `desktopHome` named as the replacement. They were also taken out of the policy templates. v4.16336.0 and later releases ignore the three keys from 12:00 PM PT on December 17, 2026, while earlier releases go on reading them. Starting November 17, 2026, users see a warning inside the app while any one of the keys is still set.